**Q: If Claude Code publishes a page from my session, can my coworkers or random people see it right away?**

They can't. A Claude Code artifact, meaning the live web page that Claude Code publishes from your session to claude.ai, is private to you until you decide to share it. Sharing is done from the page header in the browser, where there is a Share button. You have three choices of audience: leave the artifact private, share it with your organization, or publish it to a public link. Until you take that step in the header, you're the only person with access. Artifacts are offered on Pro, Max, Ultra, Team, and Enterprise plans, with further availability requirements.